To manage Claude Managed Agents on Amazon Bedrock from Terraform, choose an AWS region that offers Claude Managed Agents and have your AWS account ID ready. The Anthropic Terraform provider takes them as `aws_region` and `aws_account_id`, both mandatory. Of the four arguments below, only `workspace_id` can be omitted, and the one that selects this platform is `platform` with the value `"bedrock"`.

```hcl
provider "anthropic" {
  platform       = "bedrock"
  aws_region     = "us-east-1"
  aws_account_id = "123456789012"
  workspace_id   = "proj_01AbCdEf23GhIj"
}
```